**Decision guide: free, gated or barred in Claude for Manufacturing**

The shared `approval-gates.md` file of the Claude for Manufacturing plugin determines what a skill may do with and without a user's yes. These four checks apply its rules to common actions.

**1. Is the action only computing a figure?**
No approval is needed. A skill may count how many records would join under a normalization, because computing a figure is not applying a fix. Actually joining those records needs approval.

**2. Is the action an email to a supplier?**
The `supplier-quote-request` skill prepares it as a draft, and the buyer sends it from their own mailbox. This send gate applies to the package cover, chases, restatement requests, and award or regret notes. The buyer's yes extends to the drafts shown and their addressees. It does not reach a supplier added later or a chase still undrafted.

**3. Would the action write to a connected system?**
The write guard bars it, whether or not someone approved. The systems named are NetSuite, Infor M3, SharePoint, Outlook, Teams, Slack and Fusion. The guard gives way for a write path that a `custom-connector` engagement explicitly granted. In the case of Infor M3, calls are confined to the read table in `erp-connectors.md`.

**4. Is the action creating a new Fusion document during design work?**
This is Fusion's single narrow exception, and the file does not count it as a write to a record. It applies to `design-space-explore` and to the design step of `rfq-to-quote`, which create new documents (variants, an estimating model). Neither ever modifies a document that already exists.